**`waypoints/02_sample_size_calculation.json`**

`waypoints/02_sample_size_calculation.json` is the output file of the sample size calculator in the clinical-trial-protocol skill, part of Anthropic's anthropics/healthcare repository. If the script succeeds, the skill has Claude open this file and extract the endpoint type, the sample size per arm (`n_per_arm`), the total (`n_total`), every input assumption and the sample size adjusted for dropout. The assumptions are `effect_size`, `std_dev` or `p1`/`p2`, along with alpha, power and dropout.